Lena tests a web shop and has attached three screenshots in a Claude Code select dialog. The second one shows the wrong page. Her habit has been to cancel everything and attach the pictures again, but she would rather drop only the bad one.

Claude Code handles this through the `Attachments` keybinding context, which covers image attachment navigation in select dialogs. Its four actions and default keys are:

| Action | Default | Effect |
| :- | :- | :- |
| `attachments:next` | Right | Next attachment |
| `attachments:previous` | Left | Previous attachment |
| `attachments:remove` | Backspace, Delete | Remove the selected attachment |
| `attachments:exit` | Down, Escape | Exit attachment navigation |

While navigating the attachments, Lena uses Right or Left to select the second screenshot, presses Backspace or Delete to remove it, and leaves with Down or Escape. An `Attachments` block in `~/.claude/keybindings.json` changes any of these keys.